**Explaining the padlock icons in an inventory report**

For a law firm's software team, a weekly report lists the sites that Claude may or may not reach and puts a padlock on rules that scripts can't change. Readers keep asking what earns a rule its padlock, and the developer wants to print a reason.

These rules are domain entries in a Claude Tag Bundle. In the Claude Tag API (beta, Claude Enterprise organizations only), an entry has `read_only` set to `true` when it holds a setting that the API can't set. Examples include:

- A condition, which appears in `match.condition`.
- Its own priority, which changes its place in the order of precedence that decides which rule handles a request.
- An approval requirement.

The report can print a condition when `match.condition` isn't `null`. It can't identify the other two examples, because the API doesn't show the priority and no field marks an approval requirement.